What has already happened and what is still to come today are handled separately in Anthropic's morning-note skill, part of the anthropics/financial-services repository. Past events, written as one line per company on earnings or news with "our take" and a line for a relevant sector or macro development, go under Overnight/Pre-Market Developments. Scheduled items, each with its time, such as earnings calls, economic data releases (expectations vs. our view) and conferences or investor days, go under Key Events Today.